A tech lead named Tomasz is reviewing a contractor's pull request that adds Zoom's automated support chat to a travel booking app. The contractor copied the sample project closely, older names included, and Tomasz has to decide whether the samples or the documentation should define how the code is meant to work.

The virtual-agent skill in the partner-built Zoom plugin for Claude gives a rule: Zoom Virtual Agent integration code should follow the semantics of the current docs while mapping the legacy symbol names found in the samples. The rule exists because the two have drifted apart. The docs say "Virtual Agent", and the sample repo still includes "virtual-assistant", "liveSDK" and `ZMLiveSDKWebviewController`.

Tomasz therefore asks the contractor to take meaning and behavior from the current docs, and to map each legacy symbol from the samples onto the current concept that it corresponds to.